`pluginConfigs` in a Claude Code settings file can hold the **Project instructions** value, as an alternative to `/config`. The entry goes under the ID of the built-in plugin that reads `AGENTS.md`, which is `cc-plugin-agents-md@builtin` from v2.1.285 (earlier versions use `agents-md@builtin`). This example has Claude read both `CLAUDE.md` and `AGENTS.md`:

```json
{
  "pluginConfigs": {
    "cc-plugin-agents-md@builtin": {
      "options": { "instructionFiles": "claude-md-and-agents-md" }
    }
  }
}
```

Claude Code honors the entry in `~/.claude/settings.json`, a `--settings` file, or managed settings, and ignores it in project and local settings files.